**Documentation and problem reports**

Searching documentation, fetching it and reporting a problem are the three tasks named by three tools in a web data extraction plugin for Claude. The plugin, listed in the Claude marketplace on claude.com, is Apify. Its documentation pair consists of `search-apify-docs` and `fetch-apify-docs`, both of which end in `-apify-docs`, while the third tool is simply called `report-problem`.